**What's in a Claude Security finding, and which do I look at first?**

Open findings are listed on the Project's Findings tab. Each entry gives the vulnerability type, its severity, the affected file and line, and a description of the issue, along with the evidence and reasoning behind it and a suggested fix. If something is unclear, ask Claude about that finding in the Project's chat. For ordering, use the severity categories: the recommendation is to begin with the highest-severity items and work down the list. Claude Security is the beta vulnerability-scanning feature in Claude.ai, available to Claude Enterprise accounts.